Hannah, a QA tester, has been handed a Zoom integration and asked to confirm it returns the account's users before anyone deploys it. The app is built on the S2S (Server-to-Server) OAuth with Redis example from the partner-built Zoom plugin in anthropics/knowledge-work-plugins, which gives a short test procedure.

Redis comes first, since the app caches its access token there. She then starts the app and calls the users endpoint:

```bash
# Start Redis
docker run -d -p 6379:6379 redis

# Start app
npm start

# Test endpoints
API_BASE_URL="http://YOUR_API_HOST:8080"
curl "$API_BASE_URL/api/users"
```

Hannah replaces `YOUR_API_HOST` with the host running the app. Her `curl` call hits a protected route, so the `tokenCheck` middleware checks Redis for a token, fetches one from Zoom if none is cached, and the handler asks Zoom for the user list.